Claude stopped remembering context for a whole engineering department last week, and the IT lead wants a record of when the setting changed. She would also like to see which developers have been changing what Claude saved about them.

Audit logging, available on Claude Enterprise plans only, answers the first question: the system logs when owners turn org-level memory controls on or off. Standard conversation access logging also applies to memory entries. The second question has no log behind it, because individual members' memory edits aren't logged. For the saved content itself, memory entries are included in standard conversation history exports, and turning memory off doesn't remove them from those exports. An organization on a Team plan gets memory entries in exports but doesn't have audit logging.